**User stories for a contract repository built on Claude**

A user story states who wants a capability and why. Each story below describes a legal summarization feature backed by Claude, Anthropic's large language model, followed by the capability that supports it.

**Story 1.** *As a contract manager, I want to search our agreements by party and date.*
Metadata is the set of key facts about a document. Claude can extract and categorize it automatically, including the parties involved, dates, contract terms and specific clauses. The output suits contract management, compliance checks and searchable databases of legal information, and a need for it is an indicator that Claude fits the project.

**Story 2.** *As an associate, I want to lay two agreements side by side.*
Claude can produce structured summaries in a format fixed ahead of time. A shared layout lets a professional grasp key points quickly and compare documents easily. Acceptance test: the consistency criterion, which requires one structure and one approach across all of the summaries when several documents are processed.

**Story 3.** *As a supervising attorney, I want to confirm what a summary claims.*
Prompt Claude to attach an accurate citation to every legal point it references, so that a reviewer can verify the content. Citation is not optional polish in this field: credibility and compliance with legal standards depend on proper attribution, which is why needing precise citations counts among the key reasons to choose Claude for the job.

**Story 4.** *As a procurement lead with no law degree, I want to understand what we signed.*
Acceptance test: the readability criterion. The text must be clear and easy to understand, and for an audience of non-experts it should leave out legal jargon that could confuse them.